The scRNA-qc skill appears in an example prompt on Anthropic's Claude for Life Science Teams page, where Claude is asked to use it for QC (quality control) and filtering of a raw .h5 feature matrix file. The prompt sets limits on genes per cell and mitochondrial content and requests three outputs:

```
Use the scRNA-qc skill to perform QC and filtering on my raw_feature_matrix.h5 file. Apply standard filtering thresholds: min 200 genes per cell, max 6,000 genes per cell, max 15% mitochondrial content. Generate an HTML QC report with UMAP visualization, filtered h5ad file, and metrics CSV showing cells retained vs filtered.
```